**Q: What do I put in `tools` for computer use on Claude Opus 5.6? Do I still need a name, screen dimensions and a beta header?**

None of the three. Declare the toolset by its type alone:

```json
{
  "tools": [{"type": "computer_toolset_20260801"}]
}
```

The earlier type, `computer_20251124`, returns a 400 on Claude Opus 5.6 and Claude Sonnet 5.6, and that holds on Amazon Bedrock too. Claude Opus 5.5 rejects it on the Claude API, where the message reads `'claude-opus-5-5' does not support tool types: computer_20251124.` followed by `Did you mean one of` and the accepted types. When converting an old entry, change the type and strip out `name` and the display size.